**Lots of leads from our LinkedIn forms, few good ones. Anything in the PaidSync.ai plugin for that?**

The relevant skill is `linkedin-lead-gen-forms`, part of the LinkedIn Ads Skills by PaidSync.ai plugin in the Claude marketplace. It both reviews and builds LinkedIn Lead Gen Forms, and its stated aim is "lead quality, not just volume." To judge quality, it compares cost per lead against cost per qualified lead, with the qualified figure coming from the CRM (the business's customer relationship management system). It also examines how often forms are opened, their completion rate, and the fields and custom questions they contain.